**Resuming on a thread: resend `system`, `tools` and history, or not?**

Not in a continue request. With Resumable Messages (beta) on a Claude API message thread, you continue from the latest paused response, send `messages` as an empty array, include the resumption token, and leave out `system` and `tools`:

```json
{
  "model": "claude-opus-5-6",
  "max_tokens": 32768,
  "messages": [],
  "thread": { "type": "continue", "previous_message_id": "msg_01XFDUDYJgAACzvnptvVoYEL" },
  "resumption": { "type": "enabled", "token": "Er0BCkYIBxgC..." }
}
```

Here `previous_message_id` points at the latest paused response. As with every request of the thread, send both the `message-threads-2026-08-12` and `resumption-2026-10-08` beta headers. A response on a thread might not get a token, and this request needs one.